A research operations analyst has been told to link Claude to the places where her pilot team keeps its email, files and market data, and she doesn't know how many links to set up. Anthropic's Claude adoption roadmap for financial firms describes the usual starting set of connectors, the integrations that give Claude access to outside systems.

According to Anthropic, the set usually starts with the Microsoft 365 connector, which gives access to Outlook, Teams, SharePoint and OneDrive. To that, firms add one or two market data, research or document providers that the pilot team uses, such as FactSet, S&P Capital IQ, Morningstar, Moody's, Chronograph or Egnyte. She can install these a la carte as MCP connectors, or access them inside one of Anthropic's finance plugins. Choosing a plugin doesn't remove the setup work, because the connectors still need to be set up individually.